**Q: I'm new to the Zoom Video SDK for Web. Is screen sharing one feature with one API, or do showing my screen and seeing someone else's work differently?**

They are handled separately. The screen-share guide in the partner-built Zoom plugin, which lives in Anthropic's knowledge-work-plugins repository, treats screen sharing as two distinct operations. Sending means sharing your own screen with other participants, and it uses `startShareScreen`. Receiving means viewing a screen that someone else is sharing, and it uses either `startShareView` or `attachShareView`. An app that lets people both present and watch needs code for each direction. Of the two receiving calls, the guide labels the canvas-based `startShareView` as legacy and recommends `attachShareView`, which is VideoPlayer-based, for SDK 2.2.10 and later.